Bruno administers developer tooling for a small studio and wants a copy of each Claude Code conversation placed in a team folder when it finishes. His current method is a timer job that guesses which file changed last, and it often grabs the wrong one.

Claude Code can tell the script which file matters. Hooks and status line commands receive input that includes a `transcript_path` field, the path to the session's transcript file. This is the interface meant for scripts that react to session events. For Bruno, a `SessionEnd` hook fits: it reads `transcript_path` from its input and archives that file when the session ends.

Copying the file is different from parsing it. The transcript's JSONL entry format is internal to Claude Code and changes between versions, so a script that parses the lines directly can break on any release.